A data platform lead wants to find, later, every query that one internal tool ran against Snowflake. He also wants those queries to use UTC and to be stopped if they run too long.

Session parameters handle all three. In the Snowflake SQL API v2 they go in the request's `parameters` object, with every value written as a string. The reference in the snowflake-api skill of Anthropic's claude-tag-plugins repository names these as commonly useful:

- `QUERY_TAG` (default `""`) is free text for auditing that appears in `QUERY_HISTORY.QUERY_TAG`.
- `TIMEZONE` (account default) is the session timezone for `TIMESTAMP_LTZ` and `CURRENT_TIMESTAMP`.
- `STATEMENT_TIMEOUT_IN_SECONDS` (account default) is a server-side hard cap on statement runtime.
- `BINARY_OUTPUT_FORMAT` (default `HEX`) selects `HEX` or `BASE64` for binary columns.

```json
"parameters": { "TIMEZONE": "UTC", "QUERY_TAG": "sql-api", "STATEMENT_TIMEOUT_IN_SECONDS": "45" }
```